**Q: I'd like schema enforcement on Claude's browser and desktop actions too. Can the computer use and browser use toolsets be made strict?**

They can't. Strict tool use is enabled with `strict: true` on a tool definition, and it makes Claude's tool inputs follow a JSON Schema, but two toolset entries don't accept the flag:

- `computer_toolset_20260801`, the computer use toolset
- `browser_toolset_20260801`, the browser use toolset

The Claude API doesn't ignore the setting on these entries. A request that sets `strict: true` on either one is rejected. Leave the flag off both toolsets, and use it on tools that you define with a `name`, a `description`, and an `input_schema`.